**Showing that an agent is thinking without reasoning text**

Developers building on Claude Managed Agents should not promise users streamed reasoning text, according to the README of the assistant-ui spreadsheet analyst quickstart, because the API doesn't send any. What the quickstart can show is activity. Its chain-of-thought group, an assistant-ui element, displays "thinking" from a reasoning part that is left empty, so nothing is made up to fill it. The event behind that indicator, which in the current API signals progress only, is `agent.thinking`.